`client.beta.environments.create` in the Anthropic Python SDK creates a Claude Managed Agents environment from a `name` and a `config`. Setting the config's `type` to `"cloud"` makes it a cloud environment, and `networking` holds the network settings, here of type `"limited"` with `allow_package_managers` and `allow_mcp_servers` both true. The returned `environment.id` starts with `env_`.

```python
environment = client.beta.environments.create(
    name="my-dev-env",
    config={
        "type": "cloud",
        "networking": {"type": "limited", "allow_package_managers": True, "allow_mcp_servers": True},
    },
)
print(environment.id)  # env_...
```